# Design note: a conversation store for Claude Fable 5.2 and Claude Mythos 5.2

This service saves Messages API conversations and resumes them later. Its aim is to preserve `thinking` blocks, which carry the model's earlier reasoning.

**Store blocks verbatim.** Claude Fable 5.2 should receive its `thinking` blocks unchanged on each turn, even the empty ones. The store never trims or rewrites them.

**Record the producing account.** The API drops Claude Fable 5.2 thinking blocks that came from another account. Each saved conversation is replayed through the account that created it, or through one linked to that account.

**Record the model, and expect loss when routing to an older version.**

| Move | Earlier reasoning |
|---|---|
| Claude Fable 5.2 to Claude Fable 5.1 | Claude Fable 5.1 runs without the 5.2 blocks |
| `claude-mythos-5-1` to `claude-mythos-5-2` | Kept, as Claude Mythos 5.2 reads the blocks |
| `claude-mythos-5-2` to `claude-mythos-5-1` | Blocks dropped by the API; the request succeeds |

Routers and fallbacks can both trigger the downward moves, and no error marks them.

**Fail visibly on history edits.** The prefix check detects changes to `system`, `tools`, or earlier messages in a conversation whose thinking blocks are sent back. On Claude Fable 5.2, `thinking.block_binding.prefix_mismatch_behavior` governs the outcome. The service keeps the default, `"error"`, and watches the count of 400 errors. If an edit reaches production, `"drop_block"` can keep conversations going while it is fixed. That value requires the `thinking-binding-controls-2026-08-01` beta header, and monitoring then shifts to `input_transformations`. The service reverts afterward, because dropped blocks can push output tokens up.